Memory in the Claude app, which lets Claude remember projects and preferences, is switched on in Settings. At initial set-up, the user can let Claude generate memory from past chats. Anthropic suggests then asking a question like "what were we working on last week?" to see what Claude remembers across existing chats and connected tools.